Session budget enforcement in Claude Managed Agents belongs to the platform, which treats the budget (a dollar cap on one session's list cost) as a hard stop on spend. The feature works on any model that has a list price. When sessions are started by a deployment, the deployment applies the same budget to each session it starts.